**The `--web` link from `ant beta:sessions connect` doesn't work in a second browser. Bug?**

*I figured it was a normal localhost URL that I could reuse as long as the server runs.*

No bug: the link is single-use. When the `ant` CLI serves the Console's viewer for a Managed Agents session with `--web`, the URL it prints works once, and it must be used within two minutes. After it has opened in a tab, reloading that same tab is fine.

To open the viewer somewhere else, run the command again:

```sh
ant beta:sessions connect sesn_011CZkZAtmR3yMPDzynEDxu7 --web
```

Adding `--no-browser` stops the CLI from opening the browser automatically, so you can paste the printed URL where you want it.